To get a 9am overview of unread mail from the email-agent demo in Anthropic's claude-agent-sdk-demos repository, a developer needs a listener (an event-driven TypeScript script) that is triggered by time instead of by a message. Setting `event: "scheduled_time"` does this. The handler then receives a timestamp object and a `ListenerContext`, not an `Email`:

```typescript
export async function handler(
  data: { timestamp: Date },
  context: ListenerContext
): Promise<void> {
  // fetch unread emails and notify
}
```

The example built this way is "Daily Email Summary", id `daily_summary`, in `agent/custom_scripts/listeners/daily-summary.ts`.